Publishing a handbook policy has legal consequences: in several states it can bind the company as a contractual promise, and policies on wages, leave and accommodation are routinely read against the employer. For those stated reasons, a generated draft is not to be published or distributed unreviewed, and a licensed attorney, solicitor, barrister or other authorised legal professional must review, edit and take professional responsibility first. The warning, headed "Draft, not a policy in effect.", accompanies the output of `policy-drafting`, a skill in Anthropic's employment-legal plugin in anthropics/claude-for-legal.